**Q: `/import` isn't available in my Claude Code session on Bedrock. Can I get around that by running `claude import` from the shell instead?**

No. `claude import` is the subcommand form of `/import`, and the same restriction covers both. `/import` and `/design-sync` are unavailable on cloud providers, which includes Amazon Bedrock, and they are also unavailable through a Claude apps gateway. Routing through that gateway won't bring them back.

Commands in general still work for you, because commands are among the Claude Code features available on every provider. These two are specific exceptions, alongside `/voice`, which requires a claude.ai account, and `/list-agents`, which requires a session with cross-session messaging enabled.